Client-side `compaction_control`, the setting that has a Claude SDK tool runner replace history with a summary, is missing from five SDKs that do include a tool runner: C#, Go, Java, PHP, and Python in v1.0 and later. Server-side compaction is the option for all five. Its token-threshold form works with those tool runners when the `compact_20260112` edit is passed in the request's `context_management` parameter.